**On an older Claude Code build, writes through symlinks in an isolated worktree went through without complaint. Was that actually safe, and why are some blocked now?**

It had a gap. Before v2.1.217, the worktree-isolation guard compared path spellings without resolving symlinks. A write routed through a symlink could therefore land in the shared checkout, the location the guard is meant to protect, and path spellings that can't be verified weren't blocked. From v2.1.217, the guard resolves symlinks before checking writes and command working directories. If resolution fails, it blocks the operation with a message that the path `cannot be safely resolved`, and Claude usually retries with the direct, symlink-free path.